**Q: MCP client here. I got `notifications/tools/list_changed` with four minutes of TTL left on my cached tools. Which wins?**

The notification wins. Under the Model Context Protocol proposal SEP-2549 (created 2026-04-09, status Final), a relevant notification received while a TTL is active invalidates the cached response. The client SHOULD re-fetch regardless of how much of `ttlMs`, the server's millisecond freshness hint, remains. In your case, drop the cached list and call `tools/list` again.

"Relevant" means the notification that matches the cached method: `notifications/prompts/list_changed` goes with `prompts/list`, and `notifications/resources/updated` goes with `resources/read`, for example. SEP-2549 is preserved as accepted, so confirm details against the current MCP specification.